# Four model lists by subtraction: a memory aid for task budgets

Claude Platform's task budgets (beta, Messages API) give a model an advisory token allowance for an agentic loop. The supported models form four lists, of 15, 14, 11 and 6 entries. Each shorter list can be rebuilt by removing names from a longer one.

**Begin with 15.** The Claude API lists three Fable models (5.2, 5.1, 5), four Mythos models (5.2, 5.1, 5 and Claude Mythos Preview), five Opus models (5.6, 5.5, 5, 4.8, 4.7), two Sonnet models (5.6, 5.5) and Claude Haiku 5.5.

**15 − 1 = 14.** Remove Claude Mythos Preview, which only the Claude API lists. What is left is the list for Claude Models on Google Cloud and for Microsoft Foundry (hosted on Anthropic). Google Cloud counts once here, because its Anthropic managed and Google managed offerings name the same models.

**14 − 3 = 11.** Take away Claude Mythos 5.2, 5.1 and 5 to get Claude Platform on AWS. All three Fable models stay, so AWS has the Fable family without the Mythos family.

**14 − 8 = 6.** Return to the 14 and remove Claude Fable 5.2, 5.1 and 5, Claude Mythos 5.2, 5.1 and 5, Claude Opus 5.6 and Claude Opus 4.7. The result is Microsoft Foundry (hosted on Azure): Claude Opus 5.5, Claude Opus 5, Claude Opus 4.8, Claude Sonnet 5.6, Claude Sonnet 5.5 and Claude Haiku 5.5.

The last step shows an asymmetry between the two clouds that have paired offerings. "Google Cloud" is enough to identify a task budget list, whereas "Foundry" is ambiguous until the hosting is named. It is also the only step that drops Fable, which makes Foundry hosted on Azure the one supported platform with no Claude Fable model.